**Q: Experienced dev here. At what point does lazy-loading tool definitions on the Claude API start to pay for itself?**

The threshold is roughly 10K tokens of tool schemas. The mechanism is tool search: you set `defer_loading` on the tools that are rarely used, and their definitions load only when Claude needs them. Past about 10K tokens the savings show up, and MCP servers reach that size fast. Under it, the search step is overhead and you should leave the tools as they are.

Two checks matter. Deferred context can cost the model extra discovery turns, so compare cost per completed task on your eval. Also, the token-counting endpoint rejects server tools, so read billed input from a `max_tokens: 1` request when you measure.